A math-tutoring service wrote its first integration for an earlier Claude model. The code includes a helper that guesses each problem's difficulty and assigns a fixed number of tokens for reasoning. While bringing the tutor to Claude Opus 5.5, the developer wonders what becomes of that helper.

Two different mechanisms are involved. Extended thinking is the manual mode on earlier Claude models, where the developer sets `budget_tokens`; that is what the helper was feeding. Adaptive thinking lets the model decide for itself how much to think, steered by the effort parameter.

Claude Opus 5.5 (`claude-opus-5-5`) uses adaptive thinking, always on. The decision the helper used to make, how much reasoning a given problem deserves, moves to the model. The developer's part becomes choosing an effort setting, which defaults to `medium` for Opus 5.5 on the Claude API.